`claude.ai/admin-settings/claude-tag` is the setup page for Claude Tag, the product that puts Claude in Slack on Team and Enterprise plans. Setup happens there once, and the person doing it must be an Owner in the Claude organization. The page walks the Owner through each step. After the Owner launches, everyone in a channel that Claude is in can use Claude Tag immediately, with no per-user setup, unless an Owner restricts who can use Claude.